`high` is the default effort level on Claude Fable 5.2, and it is where an effort sweep should begin. Effort controls how deeply the model thinks, and adaptive thinking is always on for this model. A sweep runs the same evals at several effort levels so the results can be compared. After migrating from Claude Fable 5.1, rerun your evals with such a sweep included. At `high` and above, Claude Fable 5.2 thinks before almost every reply.